An on-call engineer is paged because a Zoom Contact Center integration began acting differently following a release, and he needs a short plan. The Zoom plugin, a partner-built Claude plugin in anthropics/knowledge-work-plugins, supplies three steps in its Contact Center troubleshooting guide. He starts by confirming the SDK version in production, which matters because a minimum version enforcement date may have been reached. He then reviews the changelog and deprecation notes, where a deprecated callback that was removed or changed, or new SDK defaults in channel behavior, are the likely causes to look for. Finally he adds adapter guards for optional fields and methods, that is, protective checks in the code that wraps the SDK. The first two steps investigate, and the third changes the code.